**Why a breakpoint can't be relocated mid-thread**

Continue requests in the Claude API's message threads beta send only new messages and cannot send an earlier message again. One consequence is that a caching marker, once sent, stays where you put it. The lasting placement also works in your favor: markers sent in the request that creates the thread go on working turn after turn, provided they are on the tool definitions (`tools`), the system prompt (`system`), or any message block other than the last. These markers are `cache_control` breakpoints, and the beta header is `message-threads-2026-08-12`.